Two volunteers maintain an astronomy club's chatbot, which has Claude open observatory announcements. One remembers reading that the page-opening feature qualifies for zero data retention (ZDR). The other remembers an exclusion. They want the project README to be correct.

Each has part of the picture. On Claude Platform, the web fetch tool's ZDR status is "Eligible", with two qualifications. First, restrictions apply to Covered Models. Second, `web_fetch_20260209` and later versions are by default not eligible for Legacy ZDR or EFS ZDR, because they use dynamic filtering, where Claude runs code to filter fetched content before it reaches the context window.

The chatbot's tool definition is the basic version:

```json
{"type": "web_fetch_20250910", "name": "web_fetch"}
```

That default exclusion begins at `web_fetch_20260209`, so it does not affect `web_fetch_20250910`. On a later version, `"allowed_callers": ["direct"]` turns dynamic filtering off.